# Porting note: reusing a chat exporter for remote sessions

A team already exports chat messages through the Compliance API and wants the same code to read remote (cloud) session transcripts from `GET /v1/compliance/apps/sessions/remote/{session_id}/messages`, which is available to Claude Enterprise organizations. The truncation logic needs attention.

## Why tool results matter

Claude can, in some organizations, pass connector text through a file instead of writing it in the conversation. The `tool_result` block then normally ends with extra `text` entries. An entry headed `[Text from file sha256:<hash>:<path>]` holds text that was sent to a connector, and one headed `[Text from file <path>]` holds a saved connector result. The exporter therefore scans tool results as well as tool inputs. It must tolerate missing entries, and it should expect none in local session transcripts.

## The parameter changes name and unit

| | Chat messages | Remote session messages |
| --- | --- | --- |
| Parameter | `tool_result_max_chars` | `tool_result_max_bytes` |
| Default cut for a file entry | 10,000 characters | 10,000 bytes |

For remote sessions, `tool_result_max_bytes=-1` returns more of each entry.

## Rules for the remote session caps

The endpoint has two caps, `tool_result_max_bytes` and `tool_use_input_max_bytes`, each 10,000 bytes by default. Either accepts a larger number, or `-1` for the server maximum of about 1 MiB per string. Do not use `0` to mean "unlimited," because it returns 400 Bad Request.

## Two flags to record

- `"truncated": true` marks a block that one of the caps shortened. If the block is a `tool_use`, its input is no longer valid JSON. Skip parsing, or refetch with a higher cap.
- `content_unavailable: true` marks a whole message whose content cannot be returned at all, for example because it exceeds size bounds.